**What changes and what stays fixed from one remote MCP server to the next**

A team that connects Claude to several remote MCP servers through the Anthropic MCP connector API will repeat some work exactly and redo other work from scratch. A remote MCP server is a server, deployed by a company, that offers services and tools remotely over the MCP protocol.

| Aspect | Same for every server? | Detail |
|---|---|---|
| Connection instructions | No | They are written for one server and come from the company behind it. |
| Documentation to review | No | Read the documentation of the specific server you plan to use. |
| Order of steps | Yes | Documentation comes first, authentication credentials second, and the company's connection instructions third. |
| Who vets the server | Yes | The user does, by reviewing security practices and terms before connecting. |
| When Claude uses the tools | Yes | Connected remote MCP tools are triggered like any other tool. |

The first two rows explain why a setup guide for one provider cannot stand in for another's. Adding a server means going back to that server's company for its instructions.

The vetting row is fixed in who does it, while the material under review is new each time. Having approved one company's security practices and terms tells a team nothing about the next company's, so each server gets its own review, and only trusted servers get connected.

The last row holds no matter which provider hosts the tool. Once a remote MCP tool is connected, Claude's decision to use it follows the triggering behavior that applies to all tools.